**Null or absent `actor.groups` in Inference hooks**

In an Inference hooks request body, an `actor.groups` value that is null or missing means the user's groups aren't known. It does not mean the user has no groups, which is reported as an empty list. Expect the unknown case on every request whose `actor.id` is null, such as a connection test and many requests from Claude Tag. It also occurs when Anthropic can't look up the groups. The AI security server, which is the service you run to return allow or deny verdicts, needs a default policy for it. Inference hooks are limited to Claude Enterprise organizations.